**Create, read, delete: proving that secret permissions work**

Three operations on a test secret show whether a self-hosted Claude Managed Agents server can use its secret manager: creating it under the server's name prefix, reading it, and removing it. You can run that sequence on its own, and it doesn't launch the server. Two signals tell you that it succeeded, namely exit code `0` and output that ends with a line saying `pass`. The command that performs the sequence is `cma-server validate-store -config /etc/cma-server/config.yaml`.